# Design note: rolling out Claude Code 2.1.353 behind a proxy or gateway

**Scope.** This note covers four changes in Claude Code 2.1.353 (December 18, 2026) that affect a team which routes requests through its own endpoint and manages settings centrally.

**Request headers.** For requests that combine `ANTHROPIC_AUTH_TOKEN` with a custom `ANTHROPIC_BASE_URL`, the release narrowed what sets the `x-api-key` header. Three things do: `ANTHROPIC_API_KEY`, `apiKeyHelper` or a custom header. If the proxy starts answering 401, configure one of the three.

**Sandbox approval.** When a gateway's managed settings turn on `sandbox.autoAllowBashIfSandboxed`, Claude Code asks for approval. The rollout message should mention this so that the prompt is expected.

**Settings precedence.** Three entries in user settings were changed to win over a project's `.claude/settings.json`:

- `disableAllHooks`
- `disableSkillShellExecution`
- `"skipWebFetchPreflight": false`

They do not win over `settings.local.json`. A shared project file therefore cannot override these user choices, while the local file still can.

**Rollback plan.** Starting January 6, 2027, a native install stays on its version when its release channel moves back to a release earlier than 2.1.353. A channel rollback past that point will not downgrade those machines. To put an earlier release on one, install it by number:

```bash
claude install <version>
```